A dental supplier's sales manager forwards a draft to his marketing colleague, Inés. The subject line is in capitals, ends with three exclamation marks and carries a row of smiley faces. She needs concrete grounds for toning it down.

The brand-review skill in Anthropic's Marketing plugin sets out advice on punctuation and emphasis. Exclamation marks get limited use and never more than one. Ellipses are to be avoided in most professional contexts. ALL CAPS is to be avoided, with bold used for emphasis instead. Emoji depend on the channel: minimal or none in professional channels, and where appropriate on social.

Inés cuts the exclamation marks to one at most, drops the capitals, bolds the key phrase in the body, and strips the emoji from this professional message. A social post about the same offer could keep an emoji if it suits.